**"Unpriced — unit conflict" in `daily-production-report`**

The `daily-production-report` skill of the Claude for Manufacturing plugin leaves a part unpriced, not converted, when its scrap is recorded in a different unit from its standard cost. Scrap in `box12` against a cost per `each` has no dollar figure until the plant says what a box holds. Claude reports the quantity in its own unit, marks the dollar cell "unpriced — unit conflict," and names the conflict. The part is never priced two ways. The `data-consolidate` skill applies the same rule at the join, where plant data is combined.